**Troubleshooting: where Claude Code 2.1.334 added an explanation**

Version 2.1.334 (December 1, 2026) added clearer signals for several problems. Run `claude --version` to see which version is installed.

**A step failed in VS Code and the cause is unclear.** In the new look of Claude Code in VS Code, this release made crashes, blocked tool calls, and failed MCP calls, reads, edits and slash commands state what went wrong. Steps that never ran said so. If a command stopped at a permission card, read the card: many began giving the reason that the command couldn't be checked or needed care.

**A cloud scheduled task produced nothing.** In Claude Code on the web, start with the task list, which became able to report that the last run failed, didn't run or needed input. History could then say why a run failed. Check the task's page as well, because it began labeling any connector that needed connecting or had been removed. Most cloud runs also linked back to their task.

**A managed MCP server is configured with `${...}` text.** Look at the startup output of the Claude apps gateway. From this release it warned at startup when a managed MCP server held a `${...}` placeholder that Claude Code would send as written.

**The reconnect link in Slack has expired.** Claude Tag posts "Your Claude connection expired" with a Reconnect Claude account button. After this release, pressing that button once its link had expired could also bring a private reply containing a new link.